Offering free shipping on Etsy raises two questions for a seller: what the price should be once shipping is built into it, and how profit is affected. The Product Pricing for Etsy plugin, listed in the Claude marketplace, answers both, showing the effect on profit for a single item and for an order that contains several. The skill that does this is `free-shipping-price`.